**Q: How do I give the assistant in the Slack × Claude Managed Agents quickstart subagents?**

The multiagent extension does this by setting up a coordinator with a roster of subagents. Add the following to `agents/slack-assistant.md`, where `./<other>.md` is the path to another agent file:

```yaml
multiagent: {type: coordinator, agents: [./<other>.md]}
```

You refer to the subagent by file path, and `ant apply` resolves the path and pins the version. An additional agent is itself one more `agents/<name>.md` file, which `ant apply` creates and records in `claude-lock.json`.